`description` is the string field of the `user.define_outcome` event in Claude Managed Agents (beta), and it holds the task that the agent works toward. The agent starts working as soon as it receives the event, so as a rule you should not also send a `user.message` to kick it off. A Python event dict, with `RUBRIC_MD` as the Markdown grading criteria, looks like this:

```python
{
    "type": "user.define_outcome",
    "description": "Build a DCF model for Costco in .xlsx",
    "rubric": {"type": "text", "content": RUBRIC_MD},
}
```